DocuSign, according to the gotchas file of the job-post-builder skill in Anthropic's small-business plugin, redirects unauthenticated sessions silently. The file draws out the consequence for browser automation: if the login check is skipped, the automation tries to click UI elements that don't exist, and it fails mid-flow with no clear error. This is the reason given for telling Claude to check for a login screen as soon as it navigates to DocuSign to deliver an offer letter.